**I validated a marketplace zip yesterday and forgot to save the output. Can I pull the report back up, or find it in the Compliance API activity feed?**

Neither is possible. Validate Plugin Marketplace Archive (`POST /v1/organizations/plugin_marketplaces/validate_archive`) returns a `BetaPluginMarketplaceValidationReport`, which is a report and not a stored object, so nothing in it can be retrieved afterwards. The call also records nothing on the Compliance API activity feed, so the feed has no trace of it.

To see the result again, upload the `.zip` once more, and write the response to a file if you want to keep it. The endpoint belongs to the Plugins API, which is available to Claude Enterprise organizations only and not to those with HIPAA readiness enabled.